**Q: I think I botched a permission rule in my settings. Where would Claude Code tell me, and how do I repair it?**

Two places report it. Claude Code lists a skipped, malformed permission rule in the invalid-settings dialog that appears when an interactive session starts, and it also lists the rule in `claude doctor` output. The message looks like this:

```text
Invalid permission rule "Bash(ls) x" was skipped: Malformed Tool(content) rule. Rules take the form Tool or Tool(content) and must end at the closing ")"; parentheses inside the content are literal
```

Open the settings file listed with the message and rewrite the rule so that nothing follows its closing parenthesis. For the example above, write `Bash(ls *)` in place of `Bash(ls) x`. Parentheses inside the content can stay as they are.